Late in the month, every Claude request from a code-review bot begins failing with `enforced_spend_limit_reached`, even for teams that pay through their own Claude organizations and have credit left.

The bot uses Linked billing (Claude Platform OAuth, beta), and the error concerns the bot maker's account. Each request runs in the app owner's organization, which has a monthly spend cap tied to its usage tier. When the owner hits that cap, the Claude API rejects everything the organization sends, customer-billed requests included. Customer-billed usage isn't what pushed it there, because that usage is excluded from the cap's total. The developer should look at spending the company covers itself, such as requests with `bill_to` set to `self` or with no `billing_policy`, and watch that total against the tier's cap so paying teams aren't cut off.